Rate limits in the Claude Tag API (beta, Claude Enterprise organizations only) consist of two budgets per organization. Reads, meaning every `GET`, allow a burst of 120 and then refill at 2 per second. Changes, meaning every `POST` and `DELETE`, allow a burst of 60 and refill at 1 per second. All of the organization's keys share both budgets, which are separate from its other Admin API limits. Reaching either limit returns `429 Too Many Requests`.